Everything can look normal on a Claude Enterprise MCP tunnel even though setup failed during the replacement of its setup-created certificate authority (CA). The proxy still presents the certificate it already had and does so up to that certificate's expiry, while the daily renewal stays silent about the fault until 30 days before then. Because the failure is hidden this way, a setup error has to be fixed, and setup rerun, before you continue past **Run setup**.